**Q: What's Promptfoo? It showed up at the end of a Claude RAG tutorial and I'd never heard of it.**

Promptfoo is an open source LLM evaluation toolkit. It makes it easy to build automated test suites that compare different models, hyperparameter choices and prompts against one another.

The July 2024 Claude Cookbook guide "Retrieval augmented generation" uses it to go deeper on evaluating a RAG system, after the evaluations done in the Jupyter Notebook. The motivation is growth: larger datasets and more prompts call for tooling that scales. As an example, the guide includes a recorded Promptfoo run that compared Claude 3 Haiku with Claude 3.5 Sonnet and then averages each model's score across all test cases. The Promptfoo material lives in the guide's `./evaluation` directory.